The `ssh` program on your computer is what Claude Desktop runs to open an SSH session, which is a session where Claude Code works on a remote machine such as a dev box or a cloud VM. Because Desktop goes through that program, the connection uses your SSH config, your keys, your SSH agent, and your jump host. Some cases on Windows are the exception: there, Desktop can connect without running `ssh`.